A telecom operations team runs a Kubernetes cluster that blocks all outbound traffic unless a rule permits it. They are connecting Claude to an internal network-inventory server and need to know which helper pods require openings beyond the main ones.

For the MCP tunnel stack in Claude Enterprise, the Helm chart's egress policy (`networkPolicy.egress.enabled: true`) limits the tunnel pods. In a cluster with default-deny egress, the team must also write its own rules for the chart's other pods, selecting them by their `app.kubernetes.io/component` label:

* Pods labeled `setup` need DNS, the Kubernetes API server, and either `api.anthropic.com` on port 443 or the team's forward proxy.
* Pods labeled `cert-renew` need DNS and the Kubernetes API server.

If the team sends outbound traffic through a forward proxy, the `setup` rule allows that proxy. Otherwise it allows `api.anthropic.com` on port 443.